**Q: Odd bug report: a user's tablet hits `invalid_grant`, our app launches Sign in with Claude by itself, they approve, and then their laptop loses access. Tokens are stored per device. What did we get wrong?**

The automatic launch is the mistake. In Sign in with Claude (beta), a new sign-in with offline access, the approval that lets your app keep its access, ends the user's tokens on their other devices. The tablet's sign-in ended the laptop's tokens, and a replaced refresh token returns `invalid_grant` on its next refresh. For an app that keeps tokens on each device, the right response to `invalid_grant` is to treat the user as signed out and let them start the offline-access sign-in themselves, for example from a sign-in button.